"Which model is eating our budget?" asks the founder of a pet-insurance claims assistant. The developer has only one spending total per day and has been estimating the split by hand.

The legacy Usage and Cost API can break that total apart. Its cost endpoint, `/v1/organizations/cost_report`, accepts two groupings: `group_by[]=workspace_id` splits costs by workspace, and `group_by[]=description` splits them by description. Grouping by `description` answers the founder's question, because the response then includes parsed fields such as `model` and `inference_geo` (the data residency dimension).

```bash
curl "https://api.anthropic.com/v1/organizations/cost_report?\
starting_at=2025-01-01T00:00:00Z&\
ending_at=2025-01-31T00:00:00Z&\
group_by[]=description" \
  -H "anthropic-version: 2026-10-21" \
  -H "x-api-key: $ANTHROPIC_ADMIN_KEY"
```

The endpoint needs Admin API credentials and serves Claude Console organizations. For a new integration, the Usage and Cost Analytics API (beta) offers more grouping and filtering dimensions.